A developer of a spreadsheet-cleanup agent wants to repeat the same reminder to Claude Fable 5.1 on every step of a long loop, without the model reading dozens of stacked copies by the end.

The Claude API offers turn-scoped system messages for this. A turn-scoped system message is an entry in the `messages` array with `role: "system"` and `clear_at: "next_user_message"`. As soon as a later user message exists, the API clears the earlier copies, and the model reads only the newest one. In Python, a reminder about tool batching looks like this:

```python
messages.append({
    "role": "system",
    "content": "First privately list what you need next; then request every item that doesn't depend on another's result in this one response.",
    "clear_at": "next_user_message",
})
```

The feature is in beta, and requests need the beta header `mid-conversation-system-clear-at-2026-08-21`.